**Q: My Claude Code marketplace file lives in `.claude-plugin/`, so relative plugin paths start from that folder, right? Mine don't resolve.**

They start one level higher. The file belongs at `.claude-plugin/marketplace.json` inside your marketplace's directory, and the directory that contains `.claude-plugin/` is called the marketplace root. Claude Code resolves every relative plugin source from the marketplace root, not from `.claude-plugin/`.

Suppose your file is at `team-tools/.claude-plugin/marketplace.json`. The root is `team-tools/`, and a relative source in any plugin entry is read as a path from `team-tools/`. If you wrote the paths as though they began inside `.claude-plugin/`, rewrite them relative to the directory above it.